**Making locks hold on clients signed in to a Claude apps gateway**

Once a Claude Code client signs in to a Claude apps gateway, remote managed settings from the gateway outrank both the OS policy and the managed settings file for most keys. Deploying the `allowManaged*Only` locks on the machine alone is therefore incomplete. The local file stays in place for clients that never connect, and the locks, their allowlists, and `parentSettingsBehavior: "merge"` get copied to the server side as well. Their destination there is the gateway policy's `cli` or `code` key.